Claude for iOS at version 1.260916 or above runs chat search without placing the typed terms in the request URL. Releases before 1.260916 do place them there. In a Claude Enterprise organization that encrypts its data with a customer-managed encryption key (CMEK), URL contents might be recorded in logs that fall outside that key, so an older iOS app can leave search terms beyond the key's coverage. This threshold is for chat search and doesn't describe search boxes that find items by name.